`runningContext` is a property on the response that `zoomSdk.config()` returns in the Zoom Apps SDK. A Zoom App can run in multiple surfaces within the Zoom client, and this property tells the app which one it is currently loaded in. The Zoom Apps SDK reference in the partner-built Zoom plugin, part of Anthropic's knowledge-work-plugins repository, reads it like this:

```javascript
const configResponse = await zoomSdk.config({
  capabilities: ['getMeetingContext', 'getUserContext', ...],
  version: '0.16'
});

console.log(configResponse.runningContext);
// 'inMeeting' | 'inMainClient' | 'inWebinar' | 'inImmersive' | ...
```